`read_only_repo_ids` is an optional array in a `github_access` entry of the Compliance API activity `ccr_agent_proxy_profile_created`. It holds the numeric GitHub IDs of repositories that a Claude Code agent proxy profile can read but not write to, with at most 100 IDs included. These repositories are not in `repos`, `repo_ids` or `repo_count`, which cover read-write access. The companion field `read_only_repo_count` gives the full number of read-only repositories and is not included when there are none.